**Why does `tools` on `EnvironmentWorker` take a function and not a plain list?**

The option is a factory: the worker calls it with the session's `AgentToolContext`, and it returns the tool list. Built-in tools such as bash are constructed from that context, as this Python example for self-hosted Claude Managed Agents (beta) shows:

```python
worker = EnvironmentWorker(
    client,
    environment_id=environment_id,
    environment_key=environment_key,
    tools=lambda env: [beta_bash_tool(env), get_order_status],
)
```

Here `env` is the context and `get_order_status` is a custom tool. This worker serves those two tools and nothing more. Whatever your factory returns has to name every tool that the agent can call, because the worker answers no other tool. Omit the option and you get the standard agent toolset. Go calls it `ToolsFunc`.